**Explaining why content was moderated**

Accountability and trust in content moderation depend partly on transparency about the reasons behind each outcome. When a platform wants to show users or regulators the reasoning for a moderation decision, a bare verdict is not enough and a clear explanation is needed. That requirement points toward an LLM such as Claude, which is able to write out a thorough, coherent justification for the decision.